**The task primitive in SEP-1686 is generic**

The task primitive of SEP-1686, a Model Context Protocol (MCP) proposal created 2025-10-20, is a generic request augmentation mechanism. It was deliberately not made tool-specific or method-specific, in order to maximize protocol simplicity and flexibility. Tool calls can carry task metadata, and so can `resources/read`, `prompts/get`, `sampling/createMessage` and any future request types. A task enables call-now, fetch-later execution, with state and results queried by task ID. SEP-1686 is preserved as a historical record of the experimental tasks feature in the `2025-11-25` specification.